**Anthropic's Trust Center and Commercial Terms**

The Trust Center and the Commercial Terms are the two resources Anthropic points to for more information about using its commercial offerings, which include the Anthropic API, the Console, and Claude for Work on the Team and Enterprise plans. They are also where Anthropic directs customers who want to know how to contact it about a privacy-related topic. Individuals' rights over their personal data are explained in a different document, Anthropic's Privacy Policy.